A developer building a plant-identification app prints the raw JSON of a Claude API reply and spots a field that her editor's auto-complete never offers. She starts writing code to reparse the body by hand so she can reach it.

The Anthropic Python SDK makes that unnecessary. Its responses are Pydantic models, and a property that the SDK's types don't document is kept on the model as an extra field. She can read one by name as an attribute, or collect every extra field as a dict with `model_extra`:

```python
from anthropic import Anthropic

client = Anthropic()
response = client.messages.create(
    model="claude-opus-5-6",
    max_tokens=1024,
    messages=[{"role": "user", "content": "Hello, Claude"}],
)

print(response.model_extra)
```

For a single property, the form is `response.unknown_prop`, where `unknown_prop` stands for the name of the undocumented field she saw in the JSON.